**Q: Our container crashes at startup on `AsyncAnthropicBedrock()` since the SDK 1.x bump. Where does it look for an AWS region, and which one do I give it?**

On the `anthropic` Python SDK 1.x, both `AnthropicBedrock()` and `AsyncAnthropicBedrock()` raise `ValueError` at construction when no region can be found. The lookup order is:

1. the `aws_region=` argument;
2. the `AWS_REGION` or `AWS_DEFAULT_REGION` environment variable;
3. the region configured for the boto3 session or `aws_profile`.

See whether your Dockerfile, env files or deployment manifests were supposed to provide one. If none does, set `aws_region=` or `AWS_REGION` to the region your team has confirmed, and don't guess. In 0.x the client warned and fell back to `us-east-1`, so hardcoding `"us-east-1"` is correct only if that implicit default is the region you were actually using.